**Q: A slow claim is annoying for the customer, sure, but it costs the insurer the same in the end, doesn't it?**

Not according to Anthropic's case study on DXC Technology's use of Claude. It names time as one of the key drivers of claim severity: claims that take longer to settle cost more, even after adjusting for the type of claim. There is a retention cost as well. The case study says customers leave a carrier for only two reasons, a mishandled claim or a price increase of more than 10% in a year. Property and casualty carriers run 1% margins over the long term, so the case study concludes that they can afford neither.